# How to Check Cost and Cache State Around a Resume in Claude Code

These steps use features that arrived in Claude Code 2.1.251.

**1. Find the session commands.** Run `claude --help`. From this version the help output lists `attach`, `logs`, `stop`, `respawn`, and `rm`.

**2. Attach if the session is still running.** When `--resume` points at a background session that is running, its message names the exact command to use, in this form:

```
claude attach <id>
```

**3. Read the resume information in a hook.** `SessionStart` resume hooks receive two new pieces of information: how stale the session is, and the estimated re-cache cost.

**4. Inspect the prompt cache.** Run `/cost`. It has a per-session prompt-cache line that reports the hit ratio, the misses, the tokens re-cached, and whether the cache is warm or cold. Status line scripts can read a matching object named `prompt_cache`.

**5. Check the spend limit, if one applies.** Run `/usage` and look for the Spend limit bar. The bar is for developers who work behind a Claude apps gateway with spend limits, and the corresponding status line field is `rate_limits.spend_limit`.

**6. Put a check on model switches.** The release introduced two hook events, `PreModelSwitch` and `PostModelSwitch`. They let a hook block a model switch, confirm it, or annotate it.

For a status line script, the two names to remember from this release are `prompt_cache` for the session's cache figures and `rate_limits.spend_limit` for the gateway limit.